A postdoc on his university's Enterprise plan wants the code Claude writes to call a tool installed on his Apple silicon Mac. A friend on an individual plan did this on an older app version, and he wants to repeat the steps.

The Claude Science setting is **Run directly on this Mac**, which runs code in a sandbox where it can use installed software, with files less protected than in the default virtual machine. In a chat that uses his Mac, he selects **Compute**, selects the Mac, and turns on the switch. It applies to all his Claude Science chats on that Mac.

His requirements are stricter than his friend's. The setting generally needs Claude desktop app version 19.9903 or later, but Team and Enterprise plans need 19.28495 or later, and an Owner must allow it.